A developer picks up a ticket that says only "checkout page is broken," with no steps to reproduce it. If her company uses Pendo's Novus, she can ask it for the details, because Pendo exposes everything in Novus as an audit trail. Pendo's Chief AI Officer Zain Lakhani said developers can talk to Novus to find where the rage clicks were, where the session replay went blank, and what is happening in the funnel. She can do this from Claude Code by calling Pendo's MCP, the interface Pendo offers for reaching Novus. When that call is made, Pendo spins up a managed agent session behind the scenes to do the research and return results.